**Presentations, animations and visual documents**

These three kinds of output fall under document creation, which current Claude models, including Claude 4.6 and later models and Claude Haiku 4.5, handle with strong instruction following. The first attempt is usually usable. For best results, a prompt like this one names the topic and the design qualities wanted:

```text
Create a professional presentation on [topic]. Include thoughtful design elements,
visual hierarchy, and engaging animations where appropriate.
```